**Q: New to all this. When people say "inner loop" in the AI Fluency material, what am I actually doing in that loop?**

Three things: describing what you want, evaluating what comes back, and refining. In Anthropic's 4D Framework for AI Fluency, the inner loop pairs two of the four competencies, Description and Discernment, and it runs inside the work. Suppose you are working on a short poem with an AI system. You say what you are after, read the draft you receive, judge it, and then refine. That cycle is the inner loop. It is called "inner" because it nests within an outer loop, formed by the other two competencies, Delegation and Diligence.